A cloud architect at a retail chain is asked how Claude Code would fit the company's infrastructure. The complication is an acquisition: her own division works in Amazon's cloud, the acquired business uses Google's, and a third team builds on Microsoft's. She has been searching for each case separately and losing track of the results.

Claude Academy's "Set up and govern Claude Code" page gathers the relevant references in one list. It includes an enterprise deployment overview for Claude Code, plus a dedicated guide for each of three platforms: Amazon Bedrock, Google Vertex AI, and Microsoft Foundry. The architect can read the enterprise deployment overview herself, then send the Amazon Bedrock guide, the Google Vertex AI guide, and the Microsoft Foundry guide to the matching teams.